**Q: How do I check that Claude actually picks up my plugin's agent when it should?**

The plugin-dev agent-development skill for Claude Code plugins calls this testing the agent's triggering, and it recommends creating test scenarios in four steps. First, write the agent with specific triggering examples. Second, phrase your test similarly to those examples. Third, check that Claude loads the agent. Fourth, verify that the agent provides the expected functionality once it is loaded. Suppose a `code-reviewer` agent names reviewing recent changes as a trigger: you would ask Claude, in comparable words, to review recent changes, confirm that it loads `code-reviewer`, and then confirm that a review comes back. Triggering is defined by the `description` field in the agent's frontmatter.